Prompt caching, the Claude API feature that reuses preprocessing work from earlier requests, has a high frequency requirement. It is most effective when the same content appears extremely frequently in the requests an application sends to Claude. Cached content lives for only 5 minutes by default, with each reuse refreshing the timer, so content that recurs often is the content best placed to be read from the cache.